**A notice on exit says running sessions will stop**

Lucía does freelance development on a Linux workstation. She closes her Claude Code session list one evening and sees a notice that her running tasks are about to stop. Normally they carry on after she leaves.

The list is agent view (research preview), opened with `claude agents`. Its background sessions depend on a supervisor, the part of Claude Code that restarts a session's process, and in her case none was running. Claude Code v2.1.295 changed this case on macOS and Linux: when `claude agents` exits while no supervisor is running, it no longer starts a new one. Running sessions then stop about a minute later, and agent view can print a notice saying so as it exits. Previously the exiting command started a new supervisor.

To keep her sessions going, Lucía runs this again within that minute:

```bash
claude agents
```